An IT manager has spent years tuning folder permissions on her team's Windows workstations, and she fears that a sandboxing tool will overwrite them to give its processes access.

Anthropic Sandbox Runtime (srt), whose Windows support is alpha, enforces filesystem isolation with NTFS discretionary access control lists (ACLs), and it only adds to them. The `srt-sandbox` account that commands run as has no inherent rights on the calling user's files, so access has to be granted. At `initialize()` the sandbox writes additive, inheriting explicit access control entries (ACEs). It never rewrites or replaces a path's existing security descriptor.

The entries she will see are for the sandbox account. On `allowWrite` roots, the directories configured as writable, entries are written for the sandbox group and for an identifier of the root's own.